**How to plan Zoom OAuth in the order `/setup-zoom-oauth` sets out**

The `/setup-zoom-oauth` skill, part of the partner-built Zoom plugin in Anthropic's knowledge-work-plugins repository, tells Claude to work through five steps. Several of them line up with mistakes the skill lists as common.

1. **Determine the app model and who is authorizing whom.** This comes first. Picking an OAuth grant before clarifying the actor and tenant model is one of the mistakes the skill names, so the authorizing party should be settled before anything else is chosen.

2. **Choose the correct grant flow.** The grant is the OAuth flow through which the app gets authorized, and it is selected once the first question has an answer.

3. **Identify the minimum scopes for the user flow.** Scopes are the permissions the app asks for. The skill warns against requesting broad scopes before the exact workflow has been confirmed.

4. **Define token storage and refresh behavior.** A refresh token is the credential an app uses to obtain a new access token. The skill counts forgetting refresh-token behavior and token lifecycle handling among the common errors, and it singles out one case: continuing to use an old refresh token after a successful refresh when the newly returned one should have been stored.

5. **Route into the deepest relevant reference docs.** Claude is told to do this only after the app model, grant flow, scopes, and token behavior are all clear.